**Q: Tool list for the Figma connector?**

The Figma connector in the Claude marketplace, which is the Figma MCP server, provides nine tools. Their exact names are:

```
generate_diagram
get_design_context
get_screenshot
get_metadata
create_design_system_rules
get_variable_defs
get_code_connect_map
get_figjam
whoami
```

Six of the nine names begin with get_, and the remaining three are generate_diagram, create_design_system_rules and whoami. One tool carries a caveat on the connector's listing: get_screenshot is currently limited to returning a description of screenshots in Figma when it is called in Claude and Claude Code.